**Keeping Claude Tag inside your Google Cloud organization**

By default, a project in another Google Cloud organization can grant a role to the identity Claude Tag uses, and Claude can then reach resources there. An admin who wants to narrow that reach can name the allowed organization, folders, or projects in a policy and bind it to the identity. From then on, a resource absent from all of the identity's policies is off limits for covered permissions, regardless of the roles it grants. The mechanism is a Principal Access Boundary policy. It is not required, and it should be left out when cross-organization access is wanted.